**`GetYStride()`, `GetUStride()` and `GetVStride()` in the Zoom Video SDK wrapper**

`data->GetYStride()`, `GetUStride()` and `GetVStride()` are the calls that the Zoom plugin's "UI Integration Guide for Zoom Video SDK Windows" recommends for reading the real strides of YUV video data. The guide's production quality review found that the C++/CLI wrapper, ZoomVideoSDK.Wrapper, uses a simplified stride calculation at lines 1162 and 1212 instead. It rates the issue low severity, below the wrapper's three medium-severity findings.

```cpp
data->GetYStride()
```